Hana runs a small comparison-shopping service, and her developer is tired of hand-writing a way to locate the purchase button on each store. Anthropic's beta Messages API offers a browser tool named `find` that locates elements from a plain description. Its `query` string holds a natural-language description of the element or elements, for example "search bar" or "add to cart button", and an optional `tab_id` names the tab. The result lists up to 20 matches, each with an element reference, which is an identifier such as `ref_7` that later actions can use as a target. The input is short:

```json
{ "query": "add to cart button" }
```

Because the result stops at 20 matches, a page with more matching buttons than that will not have all of them listed.